**Q: My Claude Managed Agent triages support tickets: it updates their status and assignee and produces no file. What rubric should I write for `user.define_outcome`?**

Skip the outcome and start this session with `user.message`. `user.define_outcome` with a rubric suits a job that yields one deliverable for the harness to grade. Your run changes records in an outside system instead of producing an artifact.

Claude Managed Agents sessions should be kicked off with `user.message` in three situations:

- The session is conversational.
- The agent answers a stream of questions or requests.
- The run changes records in outside systems, such as tickets, rather than producing an artifact.

Ticket triage is the third. A session uses one kickoff event or the other, so don't send both.